**Q: Our app already has a session store. How do we plug it into a commerce-agents service?**

Put it behind a `SessionStore` subclass. Under the commerce-builder plugin's `/scaffold-commerce-agent` command, a service shell built on `anthropics/commerce-agents` copies `examples/demo_common/sessions.py`, along with `build_app`, `append_user_turn` and `stream_turn` from `host.py`. The subclass overrides six storage methods:

- `read_state`
- `write_state`
- `read_messages`
- `write_messages`
- `delete`
- `session_ids_for_user`

Two rules apply to the implementation. `write_state` is a compare-and-set on the version of the record. Expiry is left to your store, so whatever expires sessions there governs these records too.